**Reviewing the plan in Claude Cowork**

Claude Cowork lets a user review Claude's approach before the task is carried out. The way to do so is to ask Claude, in the prompt, to share its plan and wait for your OK. In an audit-prep task in the Claude desktop app, for example, the prompt that asks Claude to rename and group the documents can include that request, so the approach is seen first.